**Am I right that Cox's marketing and sales agents each keep their own separate knowledge store and custom integrations?**

No. According to Anthropic's June 29, 2026 case study, the agents in Cox Communications' "ami" suite all draw on a single shared knowledge base. The suite includes CAMI, which generates marketing campaign briefs and content, and SAMI, which prepares sellers for calls, and it also supports order-fulfillment specialists. All of it connects to Cox's tools through the Model Context Protocol (MCP). The agents run on Claude through Amazon Bedrock, and Accenture, Cox's strategic transformation partner, built them.